Noor is building a reading app where tapping a word shows a two-sentence definition. Readers won't wait long, and she wonders whether a bigger Claude model would be noticeably better for such a short answer.

Sending the same definition prompt to three models through the Claude API, changing only the `model` parameter, shows the trade-off. Claude Opus 5 (`claude-opus-5`) takes the longest and reads the most polished, but that polish is wasted on a two-sentence definition. Claude Sonnet 5 (`claude-sonnet-5`) tightens the writing a little. Claude Haiku 4.5 (`claude-haiku-4-5`) returns a very competent two-sentence answer, often in under a second.

Claude Haiku 4.5 fits Noor's pop-up, since it is the fastest and lowest-cost tier and its answer is good enough to ship. This result applies to a short, simple task, and harder work such as drafting a regulatory response would probably end on Opus.